**Rebuilding a Managed Agents transcript from OpenTelemetry data**

A developer who opens a single trace to read a Claude Managed Agents session may see only part of it, since the spans of one session can land in more than one trace. Assembling a transcript or any other session-wide view means collecting spans by shared IDs. The IDs to group on are the session attributes: `anthropic.session.id`, which identifies the session, and `gen_ai.conversation.id`, which identifies the thread within it.